For extended thinking on Fable / Mythos 5, 5.1 or 5.2, Opus 4.6 and later, or Sonnet 4.6 and later, the Claude API mode to use is adaptive, which Ruby SDK code requests with `thinking: { type: "adaptive" }`. A fixed thinking budget is deprecated on Opus 4.6 and Sonnet 4.6. It draws a 400 on Opus 4.7+, Sonnet 5+ and those Fable / Mythos versions, which have removed the field named `budget_tokens`.